**`aqua-adapt`: stage 1 for existing code**

`aqua-adapt` is the version of AQUA stage 1 that applies to existing code. It is part of the Aqua plugin for Claude, whose staged workflow is named AQUA. The component stands in for three stages: Discover, Deploy and Init. It surveys the code and brings a project that already exists into the workflow, with the result, in the marketplace listing's words, that "work continues as if AQUA had built it."